GitHub hosts partner code for the beta browser and computer toolsets in Anthropic's Python and TypeScript SDKs. The Browser Use quickstart lives in the browser-use/browser-use repository under `examples/integrations/toolsets-for-claude`. The Browserbase toolset has its own repository, browserbase/claude-cua-toolset. The E2B example sits in e2b-dev/e2b-cookbook under `examples/anthropic-computer-use-orangehrm-js`. All three partners publish drivers, the code that operates a browser or desktop for Claude.